A sales engineer at a software company keeps hearing colleagues mention a framework aimed at firms that provide services to others. He wants a one-line summary of what it covers so that he can follow the conversation.

The framework is SOC 2, and the compliance-tracking skill in Anthropic's Operations plugin summarizes it in its table of common frameworks. According to the skill, SOC 2 focuses on service organizations. It lists five key requirements: security, availability, processing integrity, confidentiality and privacy. The row reads:

```
| SOC 2 | Service organizations | Security, availability, processing integrity, confidentiality, privacy |
```

"SOC 2" is also one of the trigger phrases in the skill's description, so the engineer can use that name when he asks Claude about it with the plugin installed.